Two teams at a shipping company manage Claude Code policy. The platform team lists a search server in server-managed settings, and the desktop team lists a records server in a managed settings file on each laptop. Tomasz, a backend developer, sees only one team's MCP server.

Both teams used `managedMcpServers`, the managed setting that provides remote MCP servers to every user in Claude Code v2.1.259 or later. Both places count as admin sources, meaning locations for managed settings as opposed to files that users edit. When an organization has more than one admin source, Claude Code's default is to take the servers from a single source, picked by rank. The lists aren't combined automatically, which explains the missing server. For Tomasz to get the servers from every admin source, the administrators have to merge the sources.